Dr. Osei, a clinical researcher, has stayed away from AI tools for three reasons. She would rather not paste her sensitive data into a chat, she distrusts answers that she cannot verify, and she doesn't know how she would judge a long task done without her watching.

The Claude Academy course AI Fluency for Scientists (beta) has a learning goal for each concern. By the end, a learner can get help analyzing sensitive data without sharing the data itself. A learner can also ask for answers that are checkable, meaning the code, the assumptions and the sources are shown. The third skill is handing off a whole workflow and then testing whether the result can be trusted. Dr. Osei would practice mostly through hands-on exercises in Claude.